"Claude for the financial industry" is an Anthropic guide, and it says Claude is changing how financial services teams work. The range it names runs from investment banking to wealth management to insurance. According to the guide, firms that adopt AI across their workloads, in the front office or the back office, are reporting meaningful shifts in two things: how analyst and specialist hours are spent, and how efficiently work gets done.